**Q: What's the catch with `exclude_tools`? It sounds like a free fix for Claude losing tool output, and I can't find that spelling in the Java SDK.**

The catch is space. `exclude_tools` is an option of tool result clearing (`clear_tool_uses_20250919`), part of the Claude API's context editing beta. It takes a list of tool names, and the results of those tools are never cleared. They therefore keep taking up context as the conversation grows.

Use it when Claude loses something it needs from a given tool's results, for example when it didn't save the details with the memory tool in time.

As for spelling, Java and PHP call the option `excludeTools`, while C# and Go call it `ExcludeTools`.